Finding prospects who hold a certain job title, sit at a certain level of seniority, work in a given location, or have spent a particular amount of time in their role is a people-search task. From Claude, those four criteria can be applied to Apollo's database. The marketplace connector that provides this search is Apollo.io, which links Claude to Apollo's B2B sales intelligence and sales engagement platform.